**How do I get my weekly report skill to run automatically?**

Give Claude the schedule and let it propose delivery options. In the chat where you created the skill, the Claude Academy course AI Fluency for Scientists (beta) has you send:

```
I want this to run every Monday at 9 a.m. We will need to figure out the best way for me to receive these news briefings. Give me your top three recommendations and what, if true, would make each recommendation the best one. Then go ahead and build the agent.
```

Talk it through with Claude until everything is set up. Scheduling depends on your plan: if yours can't schedule work, trigger the skill yourself each Monday.